The Datadog team's best practices, published in Anthropic's July 21, 2026 article on Datadog's Temper kernel, begin by asking whether the real bottleneck is generation or verification. The team's answer is to assume verification. Its reasoning is that agents already produce code faster than any team can review, and that failure modes pile up in the gap between what is generated and what is proven. The team's recommendation is "Invest there, not in more throughput."